**`chatTabEnabled` and the gateway's startup warnings**

`chatTabEnabled` is one of four settings that Claude Desktop stops accepting on December 17, 2026. Claude Code 2.1.340 added warnings about these four settings to the gateway, and the warnings appear when the gateway starts. The changelog entry, filed under Gateway, names `chatTabEnabled` as its one example of the four.